**No TXT value to copy while publishing a Linked billing app**

When there's no record to add to DNS and text appears where it should be, the process is blocked until the stated problem is cleared. The text might report, for instance, that your organization has 20 domain names already. Contact Anthropic support for help. This can happen in the Claude Console's **Prove your domain** dialog box, which Linked billing apps in the Claude Platform OAuth beta use to show control of a domain.